**Simulator tools still on after an Owner disabled them**

A member of a Team or Enterprise organization may find Claude's iOS Simulator tools (public beta, Claude Code Desktop on macOS) still working shortly after an Owner switched them off. Claude Desktop checks for this change about once an hour, and the tools go off at the next check. Quitting and reopening Claude Desktop skips the wait and applies it immediately. This timing belongs to the **Mobile simulators** toggle found in **Organization settings > Claude Code**.